**Sorting incoming Zoom RTMS messages by type**

Audio, video and transcript data from a live Zoom meeting need different processing, so incoming messages have to be separated first. The Zoom plugin's example for RTMS (Realtime Media Streams), in Anthropic's knowledge-work-plugins repository, begins by parsing every WebSocket message as JSON:

```javascript
ws.on('message', (data) => {
  const message = JSON.parse(data);
  handleRTMSMessage(message);
});
```

A switch on `message.type` then routes `'audio'` to `processAudio`, `'video'` to `processVideo` and `'transcript'` to `processTranscript`. That switch is the body of `handleRTMSMessage`.